Porting a hand-written stream reader from the Claude API to AWS calls for a check of which endpoint the requests go to. A reader built for raw `event:` and `data:` lines assumes plain server-sent events. That assumption fails on one endpoint, which streams Messages API responses for every Claude model but does not send them as plain server-sent events. The endpoint is Amazon Bedrock's `bedrock-runtime`. The same note is not attached to streaming on Claude Platform on AWS or to the other Amazon Bedrock listing.